If you added an encryption key during an upgrade of self-hosted Claude Managed Agents on Docker Compose, the old release needs it after a rollback. Put the new `.env` file's `CMA_STORE__CREDENTIALS_ENCRYPTION_KEY` line into the old one, and stop the old stack with `docker compose down` from its directory. Unencrypted secrets are unusable once a server has a key, so switch to the new directory, start the server there and encrypt whatever remains. Redeploying the old release comes last. This sequence is the remedy for the Compose log message `no encryption key is configured`.